Hundreds of laptop installations of the same server mean hundreds of places to patch, audit and control. If that server does nothing except wrap a SaaS API, none of those local copies is necessary, because it uses nothing from the machine it runs on. Administrators of Model Context Protocol (MCP) servers can shrink the count to one by deploying it centrally as a managed remote server, which is the recommended choice wherever local access is not required.